If a step in a proof is trivial, one sentence is enough to justify it, and that sentence should be written out. On this argument the math-olympiad skill, found in Anthropic's claude-plugins-official GitHub repository, has its presentation agent flag wording such as "Obviously…", "A standard argument shows…" and "It is trivial to see that…" while cleaning up a verified proof. The reference file `presentation_prompts.md` groups these phrases under one anti-pattern, proof by intimidation.